`stream` cannot be set on a request inside a batch for the Claude API's Message Batches API, so streaming is unavailable on this asynchronous route. The Anthropic Python SDK reflects the rule in a type name: the `params` of each batch `Request` are built as `MessageCreateParamsNonStreaming`, with no `stream` argument passed.

```python
Request(
    custom_id="request-1",
    params=MessageCreateParamsNonStreaming(
        model="claude-opus-5-6",
        max_tokens=16000,
        messages=[{"role": "user", "content": "Summarize climate change impacts"}]
    )
)
```